**Does one successful tool call cover every host and cluster that runs our MCP tunnel?**

It doesn't. For a Claude Enterprise MCP tunnel on several clusters or hosts, read the `mcp-proxy` log on each of them and have the member repeat the tool call until every one shows a new `request completed` line. The exception is a procedure that names the install to test, in which case you check that install.

When you've just added another install of an existing tunnel, the target is the new install's own log. Keep repeating the test until that log shows `request completed` with status `200` or `202`. A passing line in the log of a different install doesn't meet this condition. Read the logs within 2 minutes of each call.